A Tunnels API key that could be exposed affects more than one MCP tunnel in Claude Enterprise. In the response for a research preview tunnel showing "Use connect tokens for this tunnel" or a **Beta token**, an Owner first revokes each active key. Each tunnel's Beta token is then treated as exposed, so an Owner rotates it and contacts the Anthropic account team. A tunnel marked "This is a beta tunnel" goes through the beta tunnel steps, which archive it permanently. The last step is to check each tunnel.